Generating compliant code, handling validation of medical data and suggesting suitable error handling for patient-critical scenarios are three things that a senior developer attributed to Claude Code. The remarks appear in Anthropic's case study on the European telemedicine company Medgate and reflect that developer's own account of using the tool on healthcare software.